Before a two-day trip to Berlin, Tomasz, an associate at a venture fund, needs a short list of companies worth visiting. His firm's pipeline, meaning the set of deals in progress, holds far more entries than he can read. He wants only those based in that city, at a particular funding round, and at a certain point in the deal process. The pipeline lives in Attio, the firm's CRM (customer relationship management system).

The Attio listing in the Claude marketplace says the Attio integration lets users search and filter their pipeline by four criteria: stage, funding round, role, or location. Location, funding round and stage each match something Tomasz cares about, and role is there for narrowing by a person's position.

He adds the integration with the listing's "Add to Claude" button and filters his Attio pipeline from Claude.